**Worked example: one Bash approval relayed through a Claude Code channel**

A developer runs a TypeScript chat bridge as a Claude Code channel, an MCP server that connects a session to a chat app. Channels are in research preview (Team and Enterprise organizations must enable them), and this bridge authenticates senders and relays permission prompts.

Claude asks to run a shell command and supplies no description. The server receives `request_id` `kqmzt`, `tool_name` `Bash`, `description` `Run shell command`, and an `input_preview` holding the command. Its handler builds the outgoing message from three templates: `Claude wants to run ${params.tool_name}: ${params.description}`, then `${params.input_preview}`, then `Reply "yes ${params.request_id}" or "no ${params.request_id}"`. The first line reads "Claude wants to run Bash: Run shell command", which says nothing about the command, so the `input_preview` line with the real arguments is rendered because there is room. The server treats both fields as untrusted, and it copies the ID unchanged.

On a phone, autocorrect turns the answer into `Yes Kqmzt`. After the sender check, the handler runs:

```ts
const m = /^\s*(y|yes|n|no)\s+([a-km-z]{5})\s*$/i.exec(message.text)
if (m) {
  await mcp.notification({
    method: 'notifications/claude/channel/permission',
    params: {
      request_id: m[2].toLowerCase(),
      behavior: m[1].toLowerCase().startsWith('y') ? 'allow' : 'deny',
    },
  })
  return
}
```

The capitals still match thanks to `/i`. Lowercasing restores the ID to `kqmzt`, `behavior` becomes `'allow'`, and `return` keeps the reply from being sent on to Claude as chat.

Had the developer mistyped `yes kqmzy`, the regex would match and a verdict would be emitted. Claude Code would find no open request with that ID, drop the verdict silently, and leave the terminal dialog open.